# The Claude for Government Compliance API

Agencies that run Claude for Government can send a record of administrative activity to their own security tools through the Compliance API. It is an HTTP endpoint that serves a continuous feed of audit events: sign-ins, role changes, key creations, seat assignments and similar actions. The usual arrangement is a scheduled job that polls the endpoint and forwards each event to a log management system or a SIEM (security information and event management platform) such as Splunk or Microsoft Sentinel.

Every Claude for Government organization has the API by default. It only reads data, so someone who obtains a compromised key cannot use it to change anything in the organization.

A call is a GET request to the fixed path `/gateway-api/v1/compliance/activities` on the Claude for Government host, authenticated by a key in the `x-api-key` header. The host is the domain name that appears in the address of the organization admin portal, and an Anthropic representative can confirm it.

```http
GET https://<claude-for-government-host>/gateway-api/v1/compliance/activities?since=<start-time>&limit=500
x-api-key: <your-compliance-api-key>
```

The reply is a JSON envelope with four members: `data`, which holds the page of events, `has_more`, and the cursors `first_id` and `last_id`. An event has fields such as `id`, `type` (for example `user.signed_in`), `created_at`, `organization_id`, `organization_uuid` and `actor`, along with fields particular to its type, such as the role a user was changed to. The `created_at` value has up to six decimal places of seconds, or none.

The `actor` object says who performed the action. A `type` of `user_actor` marks a person acting through the product or admin portal. A `type` of `anthropic_actor` marks work done on the organization's behalf by Anthropic personnel or systems, such as initial provisioning, and it includes no individual identity.